# Four mistaken beliefs about self-hosted sandboxes

In Claude Managed Agents (beta), a self-hosted sandbox runs the agent's tool calls on your infrastructure through a worker process that serves the environment's queue. Each belief below sounds plausible and is wrong.

**"Our MCP server is behind a firewall, so we have to self-host."** An MCP tunnel lets Anthropic reach MCP servers in your network, and it works for sessions in Anthropic's cloud sandboxes. A private server that fronts a database or an internal API is reachable that way without a self-hosted sandbox.

**"Creating a session fails when the worker is down."** The Python SDK call below doesn't require a connected worker:

```python
session = client.beta.sessions.create(
    agent=agent_id,
    environment_id=environment_id,
)
```

The session stays queued and starts being served once a worker claims it.

**"The API says no resources of any kind are allowed."** This belief comes from the wording of a 400 error:

```text
Environment env_... is a self-hosted environment. `resources` are not supported with self-hosted environments.
```

The message is broader than the rule. It appears when the session includes a `file` or `github_repository` resource, and it doesn't tell you which type caused it. `memory_store` resources remain valid.

**"On AWS, the managed policy is the whole setup."** A worker on Claude Platform on AWS runs as an IAM principal that gets `AnthropicSelfHostedEnvironmentAccess`, but that principal needs two more actions from AWS Security Token Service: `sts:GetWebIdentityToken` and `sts:TagGetWebIdentityToken`. You write your own policy to grant the pair.